Tracing a Claude Managed Agents (beta) session back to whoever started it takes no usage report and no code. Go to `platform.claude.com/sessions` in the Claude Console, where all sessions of the workspace are listed, and find the one in question by its agent, status or creation time. The creator is given in the column headed **Created by**.